**Tool reference: Workflow, `report_findings` and bash in the orchestration mode example**

Three tools appear in Anthropic's Python example of an orchestration mode for the Claude API, which uses `claude-opus-5-6`. An orchestration mode is a session switch that makes fan-out to parallel subagents the default for substantive tasks.

**Workflow**

This is the orchestration tool. It accepts `subtasks`, an array of independent prompts to run as parallel agents. Its description is the real behavioral contract of the mode and has four parts:

| Part | What it tells the model |
|---|---|
| Opt-in rule | Use the tool only when the user explicitly asks for a workflow, or when a system message confirms the mode is on |
| Standing consent | While the mode is on, author and run a workflow for every substantive task without asking first |
| Granularity guidance | How to size the fan-out |
| Quality patterns | A verification wave, a completeness critic, multiphase sequencing |

In a verification wave, a second set of agents checks what the first set found. A completeness critic is one agent that hunts for what the others missed. Multiphase sequencing runs stages such as understand, design, implement and review as separate workflow calls, reading results in between.

The consent paragraph of the description begins this way:

```python
"Standing consent: while a system message confirms orchestration mode is on, that "
"opt-in is standing. Author and run a workflow for every substantive task by default, "
"and lean toward verifying findings adversarially. Work solo only on conversational "
"turns or trivial mechanical edits. When a system message says the mode is off, "
"revert to the opt-in rule above."
```

**`report_findings`**

Subagents receive this tool so that what they return is structured JSON and not prose.

**bash**

The shell tool is the Anthropic-defined `bash_20250124`. The example runs it locally.